**Restoring sandboxed writes when home is behind a symlink in Claude Code**

To let commands in Claude Code's Bash sandbox write to paths you already allowed under a symlinked home directory, the settings need a second entry next to each `~/` entry, not a replacement for it. Order matters: deny entries get their additions before allowed paths do. If your sandbox settings are under an administrator's control, the administrator is the one who follows these steps. The second entry uses the real path, built on the home directory location that `cd ~ && /bin/pwd -P` prints, for example `/data/you`.